**Is there a guardrail against applying my Managed Agents Terraform to the wrong Claude workspace?**

Set `workspace_id` in the provider block. Anthropic's Terraform provider then stops when the credential acts in a workspace other than the one you named. This matters in the two-configuration setup where one configuration creates a workspace and a second manages resources in it; the argument belongs in that second configuration's block.

```hcl
provider "anthropic" {
  organization_id = var.organization_id
  workspace_id    = var.workspace_id
}
```

One case works differently. When the credential is a personal or service account key scoped to the organization, `workspace_id` decides the workspace, rather than the credential deciding it.